At a book-club platform built on Zoom Video SDK, members drift in and out of discussions. A backend developer realizes that multiplying session length by headcount would overstate usage, and she needs each person's actual time.

The Zoom plugin's minutes-calculation guide (`anthropics/knowledge-work-plugins`) computes participant-minutes, the sum of every participant's duration, from GET `https://api.zoom.us/v2/videosdk/sessions/{sessionId}/participants` with `page_size` 300:

```javascript
const response = await axios.get(
  `https://api.zoom.us/v2/videosdk/sessions/${sessionId}/participants`,
  {
    params: { page_size: 300 },
    headers: { 'Authorization': `Bearer ${accessToken}` }
  }
);

const participants = response.data.participants.map(p => {
  const joinTime = new Date(p.join_time);
  const leaveTime = new Date(p.leave_time);
  const durationMinutes = (leaveTime - joinTime) / 1000 / 60;

  return {
    name: p.user_name,
    joinTime: p.join_time,
    leaveTime: p.leave_time,
    durationMinutes: Math.round(durationMinutes * 100) / 100
  };
});

const totalParticipantMinutes = participants.reduce(
  (sum, p) => sum + p.durationMinutes, 0
);
```

`join_time` and `leave_time` become JavaScript Date objects, and their difference is divided by 1000 and then by 60 to give minutes. Each person's figure is rounded to two decimals before the figures are summed.